**Briefing: what the speed-to-lead digest must do**

In the speed-to-lead skill of Anthropic's Small Business plugin, the digest is the summary where a business owner sees incoming inquiries and approves drafted replies. The skill's gotchas file assigns it four jobs.

- **Order by urgency.** The digest exists to get the owner to act. Claude is told to put hot leads first, always, with one instruction attached, and everything else after. Arrival order is the wrong order: a hot lead listed fourth in a chronological list of seven, the file says, waits until lunch.
- **Record threads left untouched.** Claude should look at the actual thread and not trust the skill's own log of what is unanswered. If anyone from the business has already replied, the inquiry gets a note in the digest and no new reply, since an automated message beneath a colleague's answer undermines that colleague and looks disorganized.
- **Flag prices.** Lead replies are supposed to give pricing direction and no number. A prospect treats a figure emailed under the owner's name as a commitment, while access, unit age and what the crew finds are things the model cannot see. If a draft does name a price, it carries a flag in the digest so the owner sees it before approving.
- **Carry batch approval.** Approving a batch in the digest is the skill's speed lever, and sending unseen is not. An owner who asks to stop being asked should get a one-line statement of what Claude can do instead, and the batch of drafts keeps being presented.